A sports-statistics app runs Claude Sonnet 5.5 in two modes: quick lookups without up-front thinking, and deep match analysis with adaptive thinking. The developer wants fans to see short descriptions of the model's progress in both and plans one shared settings object. A single object won't work, because each thinking type delivers progress-note summaries differently.

For match analysis under adaptive thinking, set `display` to `"updates"` in the `thinking` setting and include the `thinking-display-updates-2026-08-18` beta in the `anthropic-beta` header.

For quick lookups, the whole setting is:

```text
thinking: {"type": "between_tools"}
```

Its `thinking` blocks contain the summaries already. Adding `display`, or any `thinking` field besides `type`, returns a 400 error with `between_tools`, which is itself accepted only at `high` effort or below. In both modes the app renders every `thinking` block that has text.